**Why an unused device disappears from the trusted list**

A member who hasn't used an old phone or browser for Claude Code Remote Control may find that it no longer shows among the enrolled devices at claude.ai/settings/account, even though nobody removed it. This is expected behavior. An enrolled device stays trusted only while its credential gets renewed, and a credential left unrenewed runs out by itself, which takes the idle device off the list. The automatic expiry is part of Trusted Devices, the verified-device requirement for Remote Control sessions.